**Saw `httpx2` appear in `pip freeze` after installing the `anthropic` Python SDK 1.x. What is it, and is it a rewrite I have to learn?**

It is not a rewrite. `httpx2` is the maintained fork of the `httpx` HTTP library, and it is API-compatible: the classes are the same and they behave the same way. Version 1.x of the `anthropic` Python SDK uses it as its HTTP layer, where 0.x used `httpx`, so it gets installed along with the SDK. What you know about `Client`, `Timeout`, `Limits` or `HTTPTransport` carries over. The practical difference is which package the objects come from. Any such object that you hand to the SDK on 1.x has to be the `httpx2` version.